# Code review: a task and teammate hook handler in the TypeScript Agent SDK

The submitted handler logs three hook events from the TypeScript Agent SDK:

```typescript
function onTeamEvent(input: any) {
  console.log(input.team_name, input.teammate_name.toUpperCase(), input.task_subject);
  return "ok";
}
```

**Comment 1: `team_name` is deprecated.** On `TeammateIdleHookInput`, `TaskCreatedHookInput` and `TaskCompletedHookInput`, this field has been deprecated since v2.1.178. It now carries the session-derived team name and will be removed, so the log line should stop depending on it.

**Comment 2: `teammate_name` can be missing.** It is a required string on the `"TeammateIdle"` input, but it is optional on the `"TaskCreated"` and `"TaskCompleted"` inputs. Calling `toUpperCase()` on it throws when it is absent.

**Comment 3: the task fields exist only on task events.** The two task types share one field list: `task_id` and `task_subject` are required, while `task_description`, `teammate_name` and `team_name` are optional. `TeammateIdleHookInput` adds only `teammate_name` and `team_name`, so `task_subject` is not part of it.

**Comment 4: a string is the wrong return value.** A hook returns `HookJSONOutput`, which is the union `AsyncHookJSONOutput | SyncHookJSONOutput`. The object `{ continue: true }` fits the synchronous member.

The suggested revision replaces `any` with the real types:

```typescript
function onTeamEvent(
  input: TeammateIdleHookInput | TaskCreatedHookInput | TaskCompletedHookInput
): HookJSONOutput {
  if (input.hook_event_name === "TeammateIdle") {
    console.log("idle", input.teammate_name);
  } else {
    console.log(
      input.hook_event_name,
      input.task_id,
      input.task_subject,
      input.teammate_name ?? "no teammate name"
    );
  }
  return { continue: true };
}
```